**What order do name, model, system prompt and tools go in for `AgentCreateParams`?**

*I keep reshuffling the chain while creating a Managed Agents agent in Rust. A working sequence would save me time.*

The chain has two parts. The name and the model are set on the builder, before `.build()`. The system prompt and the tools are chained onto the value that `.build()` returns. You then pass the parameters to the beta `create` method and read the ID:

```rust
use anthropic::types::beta::agents::AgentCreateParams;

let params = AgentCreateParams::builder()
    .name("Coding Assistant")
    .model("claude-opus-5-6")
    .build()
    .system("You are a helpful coding assistant.")
    .add_tool(toolset);
let agent_id = client.beta().agents().create(params).await?.id;
```

`toolset` is an agent toolset built with `BetaManagedAgentsAgentToolset20260401Params::new()`. Agents are persistent, so run this once in setup and store `agent_id`.